`build_tools`, in each role's `tools/registry.py` in anthropics/commerce-agents, produces the tool list in a stable order. The built-in tools come first in a fixed sequence, with the `load_skill` enum sorted; the merchant builder adds `run_analysis` after them when it is enabled. Extensions follow in the order given, and `web_search` comes last when enabled. All registered tools ship on every request, and the executor decides when a call arrives whether it can be served.